**No keychain on this server and I can't add one. What else can I do about the MCP Inspector's unencrypted secrets file?**

Two options remain.

You can encrypt the file with a generated key. Point `MCP_INSPECTOR_SECRET_KEY_FILE` at a file containing the passphrase, which is the preferred route, or put the passphrase itself in `MCP_INSPECTOR_SECRET_KEY`. Use only one: setting both, with a non-blank `MCP_INSPECTOR_SECRET_KEY`, is an error.

Or you can keep secrets off disk altogether:

```
MCP_INSPECTOR_SECRET_STORE=memory
```

With the `memory` store, the MCP Inspector holds secrets for the session only, so you re-enter them each time.

Encryption does not remove the exposure completely. Secrets on disk still carry moderate risk even when the file is encrypted.